A school administrator named Ruth wants to alter how Claude loads her connected services for a long scheduling chat. She has been hunting for the control and cannot see where it lives.

It sits inside the chat itself, under the name **Tool access**, and governs how connectors (the services connected to Claude) are loaded. The steps are:

1. Open a chat with Claude.
2. Click the "+" button in the lower left corner of the chat, or type "/" to open the menu.
3. Mouse over "Connectors," then "Tool access."
4. Select one of the three modes: Auto, Always available, or On demand.

Ruth's selection affects only that scheduling conversation, and she can return to the menu to change it at any time.